A wedding coordinator has late additions to slot in, tables to fill and arrivals to mark off at the door. Before relying on Claude for help, she wants to see whether those jobs are matched by named actions in her event software's connector.

The RSVPify connector, which lets Claude act in the RSVPify event operations platform, publishes tool names on its Claude marketplace listing. Those concerning guests, seating and check-in include:

```
add_guests_from_contacts
add_party_member
assign_guest_to_seat
assign_guests_to_table
check_in_guest
```

Two of the names deal with adding people, `add_guests_from_contacts` and `add_party_member`. Two deal with seating, with `assign_guest_to_seat` naming a single guest and a seat and `assign_guests_to_table` naming several guests and a table. The last, `check_in_guest`, concerns check-in. The listing's example prompts are ordinary sentences, so she can describe each job to Claude in plain words.